"Dependency outage" is the last row of the fallback matrix in the Zoom plugin's distributed meeting architecture, published in anthropics/knowledge-work-plugins. The primary response is to open the circuit breaker, a component around the Zoom API dependency that blocks calls for a cool-down period after repeated failures. The fallback is to serve a degraded status and queue commands. The architecture's example meeting-create command shows that fallback:

```ts
if (!deps.breaker.canCall()) {
  // degraded mode: queue command for delayed processing
  await deps.queue.publish('meeting.create.delayed', input);
  return { accepted: true, mode: 'degraded_queued' };
}
```